**Finance asked whether chats can be labeled by budget line and exported that way. Does Claude support something like that?**

Yes, through tags, if your Claude Enterprise organization is eligible for them. Users can set tags, such as a cost code, on a claude.ai chat that isn't in a project. They can also tag local sessions and remote sessions.

In the Compliance API, both List chats and Get chat messages return a chat's tags in a `tags` object that maps each tag's key to its current value:

```json
"tags": {
  "cost_code": "CC-4410"
}
```

The field is never `null`. A chat without tags returns `{}`, so your export code can always treat it as an object. The Claude Help Center article "Track spend by cost code with project tags" explains how to check eligibility.